Every Zoom call in a small startup's Node backend needs the same failure check, and the founder wants one wrapper that logs the problem and stops. Since the Zoom plugin's GraphQL reference says the beta Zoom GraphQL API always answers with HTTP 200, the check must read the body. The reference offers a `safeQuery` function for this:

```javascript
async function safeQuery(query, variables) {
  const response = await fetch('https://api.zoom.us/graphql', {
    method: 'POST',
    headers: {
      'Authorization': `Bearer ${accessToken}`,
      'Content-Type': 'application/json'
    },
    body: JSON.stringify({ query, variables })
  });
  
  const result = await response.json();
  
  if (result.errors && result.errors.length > 0) {
    const error = result.errors[0];
    console.error(`GraphQL Error: ${error.message}`);
    console.error(`Code: ${error.extensions?.code}`);
    throw new Error(error.message);
  }
  
  return result.data;
}
```

After parsing the JSON, it tests for a non-empty `errors` array. If there is one, it logs the first error's `message` and `extensions?.code`, then throws an Error carrying that message. Otherwise the caller receives `result.data`.